**Worked example: a Qualified lead and a Hot lead**

The speed-to-lead skill in Anthropic's Small Business plugin illustrates its reply patterns with made-up prospects writing to an owner named Ray.

Dana, a Qualified lead, asked whether the business handles multi-building portfolios and what it costs. The standard reply for her bucket runs under 100 words: a greeting per the owner's voice profile, an answer to her specific question, a one-line confirmation that the business can help, two or three real calendar slots, and a sign-off per the voice profile. Her reply ends by offering to walk the sites "Thursday morning or Friday after 1."

Marcus is a Hot lead. His reply keeps the same structure but asks more directly:

```
Hi Marcus,

No cooling on a 40,000 sq ft floor is a same-day problem — yes, we can help.

I can have someone there this afternoon. Calling you in the next few minutes
to confirm the address and access.

Thanks, Ray
```

It is written plainly in the owner's voice. No line reads "This is an automated response," a disclaimer the skill says undoes the whole benefit. It also refers only to what Marcus wrote, because the skill forbids invented familiarity and calls "I saw you're doing great work," when nobody looked, a tell.

A Hot lead also means a human is told immediately. The routing message to the owner describes the lead and finishes with one instruction instead of a summary or options:

```
→ Call 503-555-0142 now.
```

That priority carries into the digest the skill produces for scheduled runs. Hot leads are always listed first, even when theirs is the only section with anything in it, because the owner reads the first section and acts. The skill warns against an unsorted chronological list that would bury a lead like Marcus.